Fifteen read-only hosted tools give Claude its view into Prefect Cloud. Ten have names beginning with `get_`: `get_automations`, `get_dashboard`, `get_deployments`, `get_flow_run_logs`, `get_flow_runs`, `get_flows`, `get_identity`, `get_object_schema`, `get_task_runs` and `get_work_pools`. Two begin with `docs_`, namely `docs_get_release_notes` and `docs_search_prefect`. The remaining three are `list_authorized_workspaces`, `orientation` and `read_events`. Together they make up the tool list of the Prefect plugin in the Claude marketplace.